Is it a typo in an ID, or is the whole integration misconfigured? A coffee roaster's developer can't tell from a bare `404` with no error code, returned when he updates Claude's settings for a Slack channel.

One extra call to the Claude Tag API (beta, Claude Enterprise only) separates the cases. He lists his workspaces without a filter, reusing the failed call's key and headers. No resource is named in that request, so its status isolates the cause:

- `200`: an ID in the failed request's path, body or query is at fault. It wasn't found, isn't his organization's, or names an Enterprise Grid workspace that isn't set up yet.
- `404`: `anthropic-beta: experimental-claude-tag-2026-10-21` is missing, or the API isn't enabled for the organization.
- Anything else: that error gets fixed first.

Had the failed request been a channel setup, he would check its Slack conditions before this test.